While updating internal notes on Claude Code's built-in tools, a platform engineer named Ife noticed that his page still listed AgentOutputTool and BashOutputTool as two separate entries, and he could not tell whether they were current. They had been retired. Claude Code 2.0.64, released December 10, 2025, removed both AgentOutputTool and BashOutputTool in favor of a single new tool, the unified TaskOutputTool. That same release let agents and bash commands run asynchronously and send messages to wake up the main agent. For notes describing version 2.0.64, Ife needed to drop the two older names and list TaskOutputTool in their place. Running `claude --version` shows the installed version, which told him whether a teammate's machine predated the change.